Access Transparency on Claude Platform delivers its records of human access by Anthropic personnel without a new endpoint or new credentials. Its `anthropic_access` activities appear in the organization's existing Compliance API Activity Feed under the existing Compliance Access Key. Audit, export and SIEM integrations already built for the Compliance API still apply. An organization whose Compliance API is off must turn it on and create a key to receive the events.